`client.Beta.Files.List` with `ScopeID = session.ID` can lag behind a Claude Managed Agents session (beta). After the session goes idle, its files may need a few seconds before the listing includes them. A C# client that finds an expected file missing should repeat the call:

```csharp
var files = await client.Beta.Files.List(new() { ScopeID = session.ID, Betas = ["managed-agents-2026-04-01"] });
```

The listing covers what the agent wrote to `/mnt/session/outputs/`.